**I heard Zoom RTMS got per-participant video in March 2026. So I can now subscribe to everyone's camera as separate streams?**

No. The March 2026 addition to Zoom RTMS is a single individual participant video pattern, which selects one participant's camera stream at a time. The RTMS media-types reference in the Zoom plugin for Claude (anthropics/knowledge-work-plugins) says plainly that it is not a multi-participant subscription feature, and that RTMS currently supports only one individual participant video stream at a time.

The plugin suggests the pattern for three needs: per-user vision processing, a moderator-selected camera feed, and deterministic participant focus instead of active speaker switching. It lets you decide whose camera you receive, but subscribing to another participant overrides the previous stream.